**Q: Can the Claude Security GitHub Action run without a Claude API key?**

Yes. The action from the Claude Security Plugin for Claude Code, `anthropics/claude-plugins-official/plugins/claude-security`, supports other authentication methods and providers, and each one changes a few lines of the workflow file. Amazon Bedrock is a typical case. You add `id-token: write` to `permissions`, add an `aws-actions/configure-aws-credentials@v4` step, and replace the `anthropic_api_key` input with `use_bedrock: "true"`. The action's other inputs stay in place.

```diff
 permissions:
   contents: read
+  id-token: write

       - uses: actions/checkout@v5
         # ...

+      - uses: aws-actions/configure-aws-credentials@v4
+        # ...

       - uses: anthropics/claude-plugins-official/plugins/claude-security
         with:
-          anthropic_api_key: ${{ secrets.ANTHROPIC_API_KEY }}
+          use_bedrock: "true"
+          # ...
```